**Handover memo for a new Organization Admin on Claude Platform**

You are taking over our data controls, so here is how the review settings fit together.

**What the setting controls.** Anthropic runs automated safety monitoring on prompts and responses. Anthropic Human Review lets a small, specialized Anthropic team review the findings.

**Where workspaces begin.** Create a workspace on Anthropic-managed storage and review is on from the start. A workspace that uses Enterprise Frontier Safeguards (EFS) is different: review is always off there.

**The two programs.** They answer different needs:

- Enterprise Data Controls, which is in beta on Claude Platform, lets us stay on Anthropic-managed storage and turn Anthropic Human Review off.
- EFS lets us bring our own storage and carry out the review ourselves.

**How access is granted.** An eligible enterprise organization on Claude Platform gets both programs by accepting the terms on the Programs page of the Claude Console, at platform.claude.com/settings/programs. Read what getting access changes before accepting. The Enterprise Data Controls beta is available under the organization's agreement with Anthropic, for instance the Internal use only terms, the Commercial Terms of Service, and the Service Specific Terms.

**Where you make changes.** Sign in as an Organization Admin and open the Data retention page, platform.claude.com/data-controls/retention. You configure review for a workspace there. Allow up to 2 hours for a change to apply, and don't treat the new setting as live before that window has passed.

**Keeping new workspaces consistent.** The Data retention page also lets you set a workspace policy. The policy enforces Anthropic Human Review settings across the organization's new workspaces, so you don't have to visit each one after it is created.